# Lecture notes: permanent effects in the Anthropic Terraform provider

Two operations in the Anthropic Terraform provider have results that no later apply can undo. This lecture covers both, and then the constructs that keep refactoring from archiving resources.

**Attaching an encryption key.** A workspace that has a key attached keeps it, with no way to detach or replace it. That holds on the Claude API, on Claude Platform on AWS, and on Claude Models on Google Cloud (Anthropic managed). The attachment steps differ among the three, and the platform configured in the provider block selects them. The key's storage location plays no part. One prerequisite is shared: Anthropic must be granted access to the key first.

**Destroying or replacing an agent.** All of the agent's deployments are archived permanently, and the plan gives no sign of it. Students often propose creating the successor agent, repointing the deployments and dropping the old agent in a single apply. The deployments are still lost, since Terraform by default destroys the old agent first. Keeping them takes two applies, with the old agent removed only in the second.

**Refactoring constructs.** Match the intent to the construct:

| Intent | Construct |
|---|---|
| Give a resource a new address | `moved` block |
| Have Terraform stop managing a resource | `removed` block with `lifecycle { destroy = false }` |
| Block a mistaken plan from archiving a resource | `lifecycle { prevent_destroy = true }` |

A `moved` block handles addresses only and can't change a resource's type.

**Discussion prompt.** Which of the two permanent effects above is invisible in the plan? The answer is the archiving of an agent's deployments.